**With notifications streaming in from an MCP server, how do I tell which subscription each one belongs to?**

Read `io.modelcontextprotocol/subscriptionId` in the notification's `_meta`. In the Model Context Protocol (MCP) specification 2026-07-28, a client opens a stream of notifications with a long-lived `subscriptions/listen` request. On notifications delivered via that stream, the server MUST include `io.modelcontextprotocol/subscriptionId` in `_meta`, so that the client can correlate each notification with the originating subscription request.

MCP notifications MUST NOT include an ID of their own, and the state of a `subscriptions/listen` request is scoped to the request itself, not to the connection underneath. If you are writing the server, add this reserved key to every notification sent on the stream.